A product manager keeps writing requirements that engineers send back because the existing software can't easily support them. Her designer colleague has a related frustration: his static mockups never show how a screen would behave.

Both cases appear in Anthropic's article "How to scale agentic coding across your engineering organization," under the heading of broader technical participation. Agentic coding tools are AI tools that understand broader context and handle multi-step tasks. With them, the article says, product managers can explore codebase constraints when writing requirements, and designers can create working prototypes from mockups. She could look into the limits while drafting, and he could bring a prototype that runs.

The article is explicit about the boundary. This use "doesn't replace engineering work but enables more informed collaboration across functions."